# Code review: a queue worker that drives Claude Managed Agents

The change under review adds a Python SDK queue worker that sends a task to a session (one run of an agent). Turns can last minutes, and the worker can't hold connections open. The submitted code waits like this, where `task_events` is a list holding a `user.message` event:

```python
with client.beta.sessions.events.stream(session.id) as stream:
    client.beta.sessions.events.send(session_id=session.id, events=task_events)
    for ev in stream:
        if ev.type == "session.status_idle":
            break
```

**Comment 1: the stream doesn't belong here.** It made sense during development, since streaming shows every tool call, partial message and state transition the moment the server emits it. That visibility costs a long-lived SSE connection, which this worker can't keep. Use polling (or the `session.status_idled` webhook).

**Comment 2: the exit condition is too loose.** Idle also occurs when a custom tool call awaits a response, and termination isn't handled. Suggested replacement:

```python
import time

client.beta.sessions.events.send(session_id=session.id, events=task_events)
while True:
    time.sleep(2)
    events = client.beta.sessions.events.list(session.id).data
    last = events[-1] if events else None
    if last and last.type == "session.status_terminated":
        break
    if (
        last
        and last.type == "session.status_idle"
        and last.stop_reason
        and last.stop_reason.type == "end_turn"
    ):
        break
```

After the loop, walk `events` to collect the `agent.message` text.

**Comment 3: archive instead of deleting.** The description proposes deleting each session after its job. Most resources do have a `delete` endpoint, which removes the record entirely, but archive is almost always the better ending for a run. After `client.beta.sessions.archive(session.id)`, the record, configuration and event history stay available for audit, and a teammate can fetch the session by ID later. Archived environments and agents are kept in the same way.